**Q: We're sketching services for a Zoom integration that creates meetings and consumes webhooks. How does the Zoom plugin for Claude suggest splitting responsibilities?**

Its "Meeting + Webhooks + OAuth Refresh Orchestration" guide uses four components:

- `TokenBroker` is the central access token cache and holds the refresh lock.
- `MeetingService` makes the REST calls, getting its tokens from the broker.
- `WebhookIngress` validates signatures, handles URL validation and enqueues events.
- `ProjectionWorker` applies events to meeting state.

Under this split, the component that receives a webhook does not update meeting state itself. `WebhookIngress` puts the event on a queue, and `ProjectionWorker` makes the state change. Likewise, token caching and refresh belong to `TokenBroker`, not to the REST code.